**Where do my tool definitions go in `createStream`?**

*Inventory-app developer:* I have a `$tools` variable ready and want Claude to look up stock while streaming. Is there a separate method for this in the Anthropic PHP SDK, or do tools belong inside the messages?

*Answer:* Neither. Call `createStream` as usual and add a named `tools` argument beside `model`, `maxTokens` and `messages`. Named arguments require SDK v0.5.0 or later.

```php
$stream = $client->messages->createStream(
    model: 'claude-opus-5-6',
    maxTokens: 64000,
    tools: $tools,
    messages: [['role' => 'user', 'content' => 'Check the stock level of item A-100']],
);
```

Feed the events to a `MessageAccumulator` to get parsed tool input on the final message. That input is empty when the JSON was invalid, so validate it before doing the lookup.